Suppose a C# client runs a tool, tries to send the result to its Claude Managed Agents session (beta), and the send fails. After reconnecting, the client reads the event history and finds the call apparently unanswered. Running it at that point would execute the tool a second time, which a client must never do. "Waiting" in the history therefore covers both calls that never began and calls whose result was lost, for any custom tool call (`BetaManagedAgentsAgentCustomToolUseEvent`).